**Q: My understanding is that the custom-connector skill in Claude for Manufacturing won't authenticate with a username and password at all. Is that right?**

Yes, passwords are out. The rule in the custom-connector skill of Anthropic's Claude for Manufacturing plugin reads "Tokens and OAuth only. Never a password." The skill's reasoning rests on how much control each kind of credential gives. A password is a standing secret: it has no expiry and no scope. A token can be scoped, rotated and revoked, and none of those steps touches anything else the account can do.